A cron job at a ski-resort booking site needs to fetch the company's Claude ceilings unattended. The developer has several credentials lying around and wants to know which will be accepted.

The Rate Limits API belongs to the Admin API, and three kinds of credential authenticate its calls:

1. A Console Admin API key.
2. An access token with the `org:admin` scope.
3. A personal or service account key scoped to the organization. Such a key has the permissions of its user or service account.

Any key scoped to a single workspace fails, and that includes workspace keys, such as the one the site's booking chat uses. For the cron job, a Console Admin API key is simple to wire in: the SDK's default client and the CLI both read it from the `ANTHROPIC_API_KEY` environment variable.